Lumonic, a Claude marketplace plugin for portfolio monitoring and reporting data, includes eight tools covering namespaces, entities, dimensions, schemas and discovery:

```
namespaces_list
namespaces_list_relationships
entities_list
entities_list_related
dimensions_list
schema_groups_list
schema_list_properties
discovery_search_properties
```

Two of them concern namespaces, two concern entities, one concerns dimensions, two concern schemas, and one is a discovery tool. Discovering entities, fields, dimensions, and metrics is among the uses that Lumonic's listing names.